**Uses of Temporarily Active Hooks**

Temporarily Active Hooks are Claude Code hooks that run only when a flag file is present and exit quickly otherwise. The hook-development reference in Anthropic's plugin-dev toolkit recommends them for four situations:

- Temporary debugging hooks
- Feature flags for development
- Project-specific validation that is opt-in
- Performance-intensive checks that should run only when needed

The reference's own example gates a security scan behind a file named `.enable-security-scan`, and it notes that Claude Code must be restarted after such a file is added or deleted.